**Creating a custom `/vendor-risk` skill**

`/vendor-risk` is an example of a skill that a user creates from their own vendor review in Claude Cowork. First tell Claude your rules for the task, such as deal-breaker controls and memo format. Then send:

```
Make what we've done in this task so far into a skill called /vendor-risk.
```

Review the resulting skill, and save it if Claude hasn't already done so. From then on it runs with your standards.